**Keeping a two-credential gateway working in the PHP SDK**

Some deployments authenticate twice: a gateway checks a token, and the Claude API behind it checks a key. The Anthropic PHP SDK release for API version `2026-10-21` rejects `new Client(apiKey: $key, authToken: $token)`, so the setup is split into three parts. The gateway strips its `Authorization` header before forwarding, since each request to the Claude API should arrive with one credential. The client receives only the token, through `authToken`. A middleware attaches the key as the `X-Api-Key` header.